Tomás, a backend developer at a logistics firm, had one pull request merged into a Model Context Protocol (MCP) repository last week. He would like to join the GitHub organization now and asks what stands in the way.

The role he wants is Member, an established contributor on the MCP Contributor Ladder defined by SEP-2148 (a Final process proposal created 2026-01-15). His merge meets one requirement: at least one merged PR or accepted contribution. The others are multiple contributions in code, documentation and/or community work, ongoing engagement instead of one-off contributions, two-factor authentication enabled on GitHub, and no objections from existing Members within 7 days. He also needs sponsorship.

The minimum timeline is 2-3 months of active participation. That period is a floor and doesn't guarantee advancement, so Tomás should switch on two-factor authentication and keep contributing.